The internal-investigation skill in Anthropic's employment-legal plugin (claude-for-legal repository) sets preconditions for a first memo draft. Claude is told to read the full investigation log, which is the matter's running record of interviews, documents and attorney notes. It then checks three things: each open issue has at least one log entry, both the complainant and the respondent have entries, and the sources checklist has been reviewed with any high-priority open items flagged. Until all three are complete, Claude is not to draft and is to warn the attorney instead.